A manufacturer's internal help desk is written in Go, and the company reaches Claude through Microsoft Foundry. The developer's test script uses an API key, but the operations group would like the deployed service to sign in with Microsoft Entra ID.

The `foundry` package in the Anthropic Go SDK supports either approach.

```go
import "github.com/anthropics/anthropic-sdk-go/v2/foundry"
```

A client comes from `foundry.NewClient(cfg)`, where `cfg` is a `foundry.ClientConfig`. The config needs `Resource` and a credential. For the test script, with the key and resource in variables, that looks like this:

```go
cfg := foundry.ClientConfig{
	APIKey:   apiKey,
	Resource: resource,
}
```

The deployed service sets `AzureADTokenProvider` in place of `APIKey` to use Entra ID. A key-based setup can also take its values from the `ANTHROPIC_FOUNDRY_API_KEY` and `ANTHROPIC_FOUNDRY_RESOURCE` environment variables.